**`diagnostics` on `Message` and `MessageCreateParams`**

In the Anthropic C# SDK, `diagnostics` is the member through which cache diagnostics are exposed. It appears on two types: `MessageCreateParams`, which holds the parameters for creating a message, and `Message`, which represents the message itself. Version 12.51.0 (2026-09-28) made cache diagnostics generally available (GA) and placed `diagnostics` on both of these types.